Several OAuth scopes for one Google credential in a Claude Tag Bundle are written with spaces as separators, and at least one is mandatory; they go in `scope`. The service account's JSON key file is mandatory too, passed as a string with the file's text in the secret field `key`. These two fields of the Claude Tag API (beta, Claude Enterprise organizations only) belong to the credential type `gcp_service_account_key`.